# Lab: rotate, observe and remove a practice Claude Tag credential

This Python exercise uses the Claude Tag API, a beta feature for Claude Enterprise organizations only. You need an Enterprise Admin API key with `write:claude_tag` and a disposable `bearer` credential (a token sent in an HTTP header) in a Bundle that's attached to a Slack channel. Substitute your own IDs.

**Part 1: rotate.** After reading the credential to check its hosts and settings, run:

```python
import os
import anthropic

client = anthropic.Anthropic()
credential_id = "apc_01SvpyRQK3nN6eH9uhRA7n1q"
bundle_id = "capp_011CZkZjLP1cWxj5EtMmdgbq"
secret = os.environ["NEW_BILLING_API_KEY"]

credential = client.beta.organization.claude_tag.bundles.credentials.update(
    credential_id,
    bundle_id=bundle_id,
    auth={
        "type": "bearer",
        "headers": [{"name": "Authorization", "value": f"Bearer {secret}"}],
    },
)
print(credential.id)
```

The printed ID matches `credential_id`. If your credential uses several headers, put all of them in `headers`, because the list you send takes the place of the stored one.

**Part 2: observe.** Claude Tag adopts the new secret within about a minute, even for work that began before the update. Keep the old secret valid at the service for a few minutes, and revoke it afterward.

**Part 3: remove.** This step can't be undone, and it works only on a credential that isn't read-only.

```python
deleted = client.beta.organization.claude_tag.bundles.credentials.delete(
    "apc_01SvpyRQK3nN6eH9uhRA7n1q",
    bundle_id="capp_011CZkZjLP1cWxj5EtMmdgbq",
)
print(deleted.bundle_credential_id)
```

The `apc_` value goes first, and the `capp_` value is passed by keyword. The output is the removed credential's ID. Participants who repeat the lab in another language read it from `BundleCredentialID` in Go and C#, `bundleCredentialID` in PHP and `bundleCredentialId` in Java.